Months ago, Ingrid gave one Slack channel at her accounting firm its own instructions for Claude. Now she wants the channel to drop them and follow what is set above it, while its other settings stay as they are.

In the beta Claude Tag API, `BetaClaudeTagSettingsUpdate` holds the settings to change, and it treats omission and null differently. A setting left out is unchanged. A setting sent as null is cleared, so it is inherited. Ingrid's settings for the update are:

```json
{"instructions": null}
```

This clears the channel's `instructions`, which are then inherited, and leaves omitted settings such as `model` and `guest_policy` untouched. Her script should not fill unused fields with null, because each of those would be cleared as well.